**Skill sharing on Claude Team and Enterprise plans**

Skill sharing lets you give your team a skill, which is a saved set of instructions for one task. It is available on Claude Team and Enterprise plans unless skill sharing is off for your organization. A shared skill such as territory-review packages your process, so colleagues can run it on their own territories and get decks in the same format. Each person turns the skill on before the first use.